Two analysts at the same insurance company compare screens. Hana types every request into a single conversation, while Luis, on the same Enterprise plan, must choose a mode before he starts. Luis assumes that something is broken.

The difference is expected. Hana has the unified Claude experience, which puts chat and Claude Cowork in one conversation. Access to it can differ even between accounts on the same plan, and on Enterprise plans it can also depend on the user's role.

Luis can confirm his status in the message box: seeing both **Chat** and **Cowork** options means that the unified experience hasn't been enabled for his account yet. On Team and Enterprise plans, the next step is to ask an Owner whether **Chat and Cowork unified** is turned on for him. Until he has it, Luis uses chat and Cowork separately.